**Status of Bundle domain management in the Claude Tag API**

The Claude Tag API lets an organization add, list, read, update and delete a Bundle's domain entries, the allow and block entries that select requests by host, port, method and path. This capability is in beta and is available to Claude Enterprise organizations only. Its beta header value is:

```
experimental-claude-tag-2026-10-21
```